Knowing which Zoom rate limit applies to a call starts with knowing the endpoint's category. Get Daily Usage Report and List Devices count as Heavy. Create Meeting, List Meetings, List Webinars, List All Recordings and Get Past Meeting Participants count as Medium. Get A Meeting, Update A Meeting, Add Meeting Registrant, Get Meeting Recordings and Delete Meeting Recordings count as Light. These examples appear in the rate-limits reference of the Zoom Plugin for Claude.